**I've handled privacy reviews for years and want to see how Anthropic's legal plugin treats DPIAs and DPOs. What triggers does its compliance-check skill give?**

For a data protection impact assessment (DPIA), the `compliance-check` skill in the Legal Productivity Plugin says that the GDPR (General Data Protection Regulation) requires one for processing likely to result in high risk to individuals. For a Data Protection Officer (DPO), it says to appoint one if required, and gives three cases: a public authority, large-scale processing of special categories, and large-scale systematic monitoring. Both obligations are conditional in the skill's summary. The skill states that it does not provide legal advice and that qualified legal professionals should review its assessments.